After watching a retailer's stock climb for several weeks, a trader wants to see day by day whether trading activity has grown along with the price. A single one-year return figure would hide that. The `/research-equity` command in the partner-built LSEG Financial Analytics Plugin, in Anthropic's financial-services GitHub repository, has a step for recent price action detail.

It calls `tscc_historical_pricing_summaries` with these two settings:

```
interval: "P1D"
tenor: "3M"
```

The `P1D` interval gives daily data points, and the `3M` tenor covers three months. From the result, the command extracts daily OHLCV data (open, high, low, close and volume), volume trends and recent momentum. The volume trends address the trader's question about activity, and the momentum reading describes the recent price direction. This step follows the command's one-year performance step, which uses `qa_historical_equity_price`.